A running call on the Claude Messages API is a tool call whose most recent `tool_result` block has `status: "running"`, which is how async tools let a slow tool's outcome arrive later. The API never requires such a call to end, so an application may abandon the conversation after a user cancels or during a process shutdown. The call's state is read only from the conversation, though. If those messages are sent again, the call still appears to be running, and Claude might wait for a result that never comes. Unless the real outcome can still be delivered, the application should end the call.